**Pin or follow: how do I control which version of a delegate agent runs when I list it in `predefined_agents`?**

With the Anthropic Terraform provider, what you put in `version` decides it. Every change to an `anthropic_beta_agent` publishes a new version, numbered from 1. Reference the resource's `version` attribute, and the entry follows that agent: any apply that changes it also updates the list. Write a literal instead, and the entry stays pinned to that version.

```hcl
predefined_agents = [
  # follows the researcher
  { agent = { id = anthropic_beta_agent.researcher.id, version = anthropic_beta_agent.researcher.version } },
  # stays on version 2
  { agent = { id = anthropic_beta_agent.reviewer.id, version = 2 } },
]
```

The same rule applies in `subagents.enabled.predefined_agents` and `workflows.enabled.predefined_agents`, the two lists under the `multiagent_20261001` type.